A ticketing company wants to clear an old "Festival pilot" project out of its Claude Console list. One engineer suggests shelving it now and restoring it later if something turns out to depend on it. A forgotten reminder-email job may still use a key from that project.

The project is a Claude Platform workspace, and archiving a workspace can't be undone, so the restore plan would fail. The effect on credentials is fast. Within seconds, archiving archives every Developer API key created for that workspace. Keys scoped to the organization, which choose a workspace through a workspace ID header on each request, can no longer act in the archived workspace either.

The team should find out first whether the email job uses one of the workspace's keys or sends its workspace ID, and move the job elsewhere before archiving.